**Choosing the right text type after `RunToCompletion`**

Two similar names invite a slip when extracting Claude's answer from the beta tool runner in the Anthropic Go SDK. The final message is a `*BetaMessage`, so its blocks belong to the Beta namespace. Loop over `message.Content`, narrow each block with `block.AsAny().(type)`, and write the case for the prefixed name: not `TextBlock`, but `anthropic.BetaTextBlock`.

```go
message, err := runner.RunToCompletion(context.Background())
if err != nil {
    log.Fatal(err)
}

var answer string
for _, block := range message.Content {
    switch block := block.AsAny().(type) {
    case anthropic.BetaTextBlock:
        answer += block.Text
    }
}
fmt.Println(answer)
```